**High-Level Scenarios for Meeting SDK Linux**

"High-Level Scenarios for Meeting SDK Linux" is a guide shipped with the Zoom plugin, a partner-built Claude plugin in Anthropic's `knowledge-work-plugins` GitHub repository. It describes common architectures for Zoom meeting bots, such as a transcription bot and a recording bot. Its focus is on patterns that remain stable across versions of the Zoom Meeting SDK for Linux, and it adds flexible approaches for handling API changes between those versions. The file is at `partner-built/zoom-plugin/skills/meeting-sdk/linux/concepts/high-level-scenarios.md`.